On its own, `interleaved-thinking-2025-05-14` does not make Claude Opus 4.5 or Claude Haiku 4.5 reason between tool calls. The beta header is one of two requirements for interleaved thinking on those models in the Messages API. The second is extended thinking, and a developer should know that extended thinking is deprecated. With either piece missing, these two models do not interleave.